**What a task budget covers**

A task budget in Claude Platform is a token allowance given to Claude for the full agentic loop, the entire run of steps in an agentic task. The budget is advisory, and its purpose is to help the model self-regulate when the task is long. It sits near the `effort` parameter as a related control: effort sets how much work goes into a response, whereas the task budget gives Claude a token figure for the loop as a whole.